**Can a console-delivered Claude Code hook only block things, or can it approve them too?**

*I thought hooks were purely a veto mechanism.*

A hook that your organization delivers from the Enterprise Admin Console can approve a tool call as well. When the hook answers `allow`, Claude Code goes ahead with the call and skips the prompt to the developer. The exception is a call that matches a deny rule or an ask rule; those rules still apply.

Be careful with shell commands in particular. By default, a Bash command that your hook approves runs outside the sandbox, so an `allow` answer removes the developer's review and, by default, the command has no sandbox around it.